A mechanic with many years on the floor will not accept a ranked list of causes just because software produced it. He wants to read what was done the last time this grinder acted up.

The breakdown-diagnosis skill in Anthropic's Claude for Manufacturing plugin gives him that. Behind each candidate cause it cites the actual work order numbers and close-out notes, the free text written by technicians on past jobs, so he can read the earlier repair instead of taking the ranking on trust. Some candidates have no record behind them. The skill does not omit these, because an experienced hunch is worth stating, but a candidate with no citation is labelled as a guess and marked as reasoning rather than evidence. The mechanic can tell which entries rest on the plant's records and which do not.